`seedance-2.0-i2v` (Seedance 2.0 Image-to-Video) is a model that the QuickDesign skill tells Claude not to pick autonomously. If Claude finds itself considering i2v, it has two options: default to `seedance-2.0-r2v`, the reference-to-video model, or route the choice through `AskUserQuestion` so that the user can explicitly select i2v. The model card ties this instruction to cardinal rule #0 in the skill's `SKILL.md` file.